# Runbook review: handling the Claude Tag guest refusal

A support team drafted a runbook entry for the Slack reply "Claude doesn't respond in channels that include guests". The draft lines and review comments follow.

> **Draft:** This message means someone tightened our settings.

*Comment:* Not necessarily. Claude Tag posts it when the channel has one or more Slack guest accounts and the guest setting for the channel's scope (the channel, its workspace, or the **Slack** page) is **Restrict**. That is the default value, so nobody has to have changed anything.

> **Draft:** Search the console for "Allow Claude to work in channels with guests".

*Comment:* That wording comes from the refusal message. The admin console labels the setting **How should Claude work in channels with guests**. Give readers the console label.

> **Draft:** Escalate to a Slack admin.

*Comment:* The message names a claude.ai organization owner, not a Slack admin. Correct the escalation target.

> **Draft:** The only fix is a settings change.

*Comment:* Add the alternative. Open Channel details -> Members, filter by "guests", and remove them, or continue the conversation in a channel without guests. Since no setting is modified, other channels behave as before.

> **Draft:** If the message mentions sharing but the channel is only in our sidebar, treat it as a false alarm.

*Comment:* Delete this. On Enterprise Grid, what matters is where the channel was created. One made at the organization level counts as shared across workspaces although just one workspace's sidebar lists it, so shared-channel messages can legitimately appear there.